After `deployment_run.succeeded`, a Claude Managed Agents webhook (beta) meaning that a scheduled run created its session, there are two ways to follow the work. Subscribe to session events, or fetch the deployment run and read `session_id`, which is named `sessionId` in Java, `sessionID` in PHP, and `SessionID` in C# and Go. After `deployment_run.failed`, where no session was created, fetch the deployment run for the error details.